A provisioning job at a telehealth startup loses its connection while storing a secret for the scheduling service, so it sends the request again. The retry comes back with status `409`.

The job uses the Claude Tag API (beta, Claude Enterprise organizations only) to add a credential to a Bundle, which holds Claude's repositories, plugins and credentials. The code `credential_already_exists` says that another credential of the Bundle has the same `allowed_hosts` and `path_prefixes`. That credential's ID is in `error.details.credential_id`.

After a resend like this one, the match is usually the credential that the first request added, and the job needs to do nothing more. If the error appears without a resend, the job should read the credential with that ID before changing it. It might hold a secret belonging to someone else, which can't be restored.